**A "Labeled" badge with nothing behind it**

An airline's file browser for claude.ai uploads shows a "Labeled" badge whenever the classification lookup reports success. Users click some badges and see an empty panel. The developer had read success as "at least one marking exists."

In the Compliance API's `purview_sensitivity_labels` object, which reports Microsoft Purview sensitivity labels in beta for Claude Enterprise organizations, a `type` of `found` means that `labels` lists up to 16 labels that Anthropic found. The list can be empty, and it can be incomplete. Base the badge on the array's contents, as in this Python check:

```python
psl = file.get("purview_sensitivity_labels") or {}
show_badge = psl.get("type") == "found" and bool(psl.get("labels"))
```

Size the panel for as many as 16 entries. Title it "Labels found" and avoid "All labels," because the file may have had labels that the list leaves out.